The token type looked ordinary: `bearer`, one of the four types that the Claude Tag API can add. Yet the developer maintaining integrations for a car rental company saw `read_only` set to `true` on the fleet-tracking credential and couldn't update it from code. It turned out that the credential carried a limit on HTTP methods.

In the Claude Tag API, which is in beta and limited to Claude Enterprise organizations, a Bundle credential is read-only when it has a setting that the API doesn't have. A limit on HTTP methods is one such setting. Another port and extra JWT claims are others. By comparison, a credential added through the API applies to HTTPS requests on port 443 using any method.

An update or delete on the fleet-tracking credential returns `400` with `credential_read_only`, so people make those changes in claude.ai.